Walt owns a small HVAC company and takes both a paycheck and a share of the profits from it. He wants a tax estimate and isn't sure that the same math his freelancer friends use applies to him.

The gotchas file of the tax-season-organizer skill, in Anthropic's small-business plugin, treats applying self-employment (SE) tax to an S-corp owner's full income as a bad pattern. It says that for S-corp shareholders, SE tax applies only to W-2 wages and not to K-1 distributions.

Since the structure changes the calculation, the skill tells Claude to ask the user to confirm their business structure before running any numbers. If the structure is uncertain, Claude is to default to sole proprietor math and note that assumption. Should Walt not know how his company is set up, his estimate would say that it assumes a sole proprietorship.